`Cancel`, on the Claude Go SDK's `client.Messages.Batches` service, hands back a pair: the Message Batch it acted on and an `error`. A Message Batch is an asynchronous job made of Messages API requests. After confirming that the error is nil, the caller can inspect the returned batch, whose `ProcessingStatus` field holds the value `"canceling"`.

```go
canceled, err := client.Messages.Batches.Cancel(ctx, batch.ID, anthropic.MessageBatchCancelParams{})
if err != nil {
    log.Fatal(err)
}
fmt.Println(canceled.ProcessingStatus) // "canceling"
```